Delegated and agentic access is an in-scope area for the Model Context Protocol (MCP) Authorization Interest Group. It gathers use cases for on-behalf-of token exchange, downstream resource access, audience restriction, and consent in situations where an MCP client acts through chains of agents or tools. The area overlaps heavily with the agentic use cases of a related group, the Agents IG (Interest Group).